**I'd like config.json to sit under its own Config folder in Solution Explorer for my Zoom Meeting SDK Windows project. Which file controls that, and what goes in it?**

That is set in the `.vcxproj.filters` file. The `zoom-meeting-sdk-windows` skill, from the partner-built Zoom plugin in Anthropic's knowledge-work-plugins repository, has you declare a filter named "Config" with a `<UniqueIdentifier>` GUID and then assign the file to it:

```xml
<ItemGroup>
  <Filter Include="Config">
    <UniqueIdentifier>{GUID-HERE}</UniqueIdentifier>
  </Filter>
</ItemGroup>
<ItemGroup>
  <None Include="config.json">
    <Filter>Config</Filter>
  </None>
</ItemGroup>
```

Replace `{GUID-HERE}` with an actual GUID. The filter makes `config.json` appear under a "Config" folder in Visual Studio's Solution Explorer.